# Troubleshooting: errors and warnings in organization-run Claude Code setups

**A developer behind a Claude apps gateway receives a 429 although another upstream is configured.**
An upstream is a destination the gateway passes requests to, and a 429 is the HTTP status for a request that hit a limit. Claude Code 2.1.267 (September 9, 2026) changed upstreams that use `forward_user_identity`: for a developer whose email was forwarded, the 429 came back as-is and the gateway stopped failing over to the next upstream. The purpose was to make the proxy's per-user limits hold, so this response is expected.

**The organization's policy does not load.**
Run `/status` in a session or `claude doctor` in a shell and read the "Organization policy" line, which 2.1.261 (September 4, 2026) added. It states the cause, such as a proxy not passing the endpoint through.

**The gateway returns 403 while loading managed settings.**
Version 2.1.261 rewrote this message. It stopped recommending a new sign-in and said that Claude Code may not be enabled for the organization.

**A request stalls with no response headers from the API.**
In 2.1.261 the retry was changed to wait up to `API_TIMEOUT_MS`, which defaults to 10 minutes, where it previously waited another 3 minutes. The messages shown in this case were updated to say what to change.

**The self-hosted runner prints a git proxy warning on some sessions.**
Release 2.1.267 made the runner report `--use-anthropic-git-proxy` to the server when it registers. It also started printing one warning for each session that still clones through the legacy git proxy, so the warning identifies those sessions.